The `/review-contract` skill in Anthropic's Legal Productivity Plugin gives Claude three routing tasks when a Contract Lifecycle Management (CLM) system is connected via MCP. Claude is to recommend the appropriate approval workflow based on contract type and risk level. It is to suggest the correct routing path, with standard approval, senior counsel and outside counsel given as examples. It is also to note any required approvals that follow from the contract's value or from risk flags.